# Two Google Cloud offerings, two ways to isolate ZDR traffic

Claude Models on Google Cloud comes in a Google-managed form and an Anthropic-managed form. For a company giving zero data retention (ZDR) only to eligible end customers under the Platform Zero Data Retention terms, they work differently.

| | Google managed | Anthropic managed |
| --- | --- | --- |
| Unit of separation | Google Cloud project | Workspace |
| How you know access is on | The Anthropic account team confirms it | You confirm retention settings and send a test request |

**Anthropic managed.** An organization admin makes one workspace for eligible end customers and another for ineligible ones, as on the Claude API and Claude Platform on AWS. Avoid the Default Workspace for both groups. Each request names its workspace, which is also how Claude Platform on AWS behaves. The Claude API differs: workloads there hold a credential per workspace, such as a service account's federated token.

**Google managed.** ZDR may not stay inside one project. It can extend to all projects linked to your company, even ones you or Anthropic link after acceptance, and possibly to models the terms don't include. Google Cloud's project-level retention setting might not block it. Reversal isn't available to you, and perhaps not to your account team.

For requests that must stay off ZDR, such as ineligible end customers calling covered models, start a fresh project that meets its models' 30-day data retention requirement. Have the account team keep ZDR off it, and link it in the Verification Portal only after they confirm.

Whichever form you use, contact your account team before accepting the terms, and verify access before you move eligible traffic. Amazon Bedrock and Microsoft Foundry also depend on the account team's confirmation.